**Every removal command I've seen for Claude Enterprise MCP tunnels says `mcp-tunnel`. Ours is installed as `tunnel-eu` via Argo CD, and we also have a Compose host. What do I adjust?**

These conventions apply unless a step says otherwise:

- Helm commands assume `values.yaml` and the name `mcp-tunnel`.
- An install with another install name uses that name in place of `mcp-tunnel` in each step and command, so yours use `tunnel-eu`.
- Argo CD and `kubectl apply` installs, Kustomize included, follow the Helm instructions wherever their tool has none of its own.
- Docker Compose commands run in the install's deployment directory.

For your Argo CD install, listing pods becomes:

```bash
kubectl -n tunnel-eu get pods
```

On the Compose host, change into that install's deployment directory before running anything.